**`client.beta.organization.claudeCode.managedSettings` in the Anthropic TypeScript SDK**

`client.beta.organization.claudeCode.managedSettings` is the beta namespace in the Anthropic TypeScript SDK (anthropic-sdk-typescript) for an organization's Claude Code managed settings. It groups three sub-resources: `configuration`, `rbacGroups` and `rbacGroupDefault`. Every method on them calls an HTTP path that begins with `/v1/organizations/claude_code/managed_settings/`, followed by `configuration`, `rbac_groups` or `rbac_group_default`.

```typescript
client.beta.organization.claudeCode.managedSettings.configuration    // .../managed_settings/configuration
client.beta.organization.claudeCode.managedSettings.rbacGroups       // .../managed_settings/rbac_groups
client.beta.organization.claudeCode.managedSettings.rbacGroupDefault // .../managed_settings/rbac_group_default
```